It is the last day of the month, and the bookkeeper for a landscaping firm has two questions waiting. The owner wants the total still due to the firm's contractors, and a tree surgeon has phoned to ask what became of his payment.

In the Wingspan plugin for Claude, both questions belong to the `checking-payments` component. It looks up what a company owes its contractors through Wingspan, and it looks up what has happened to a particular payment. Its description says to use it for questions such as "what do we owe", "what did we pay last month" and "how much is outstanding". The bookkeeper can ask Claude "what do we owe" for the owner's figure, then ask about the tree surgeon's payment to learn what has happened to it.